Hana has joined a small agency as an integration developer. Her first ticket asks her to store a set of sign-in details through the Claude API, replace them when they change, and retire old ones. She needs to know where those requests go.

In the Claude API beta, credentials are nested under a vault, so every path begins with `/v1/vaults/{vault_id}`, where `{vault_id}` is the vault's ID:

```
POST   /v1/vaults/{vault_id}/credentials                           Create a Credential
GET    /v1/vaults/{vault_id}/credentials                           List Credentials
GET    /v1/vaults/{vault_id}/credentials/{credential_id}           Retrieve a Credential
POST   /v1/vaults/{vault_id}/credentials/{credential_id}           Update a Credential
DELETE /v1/vaults/{vault_id}/credentials/{credential_id}           Delete a Credential
POST   /v1/vaults/{vault_id}/credentials/{credential_id}/archive   Archive a Credential
```

Creating and listing need only the vault's ID. The other four operations also need `{credential_id}`, the ID of one credential, so Hana's code keeps both values. An update is a `POST` to the credential's path, and archiving is a `POST` to its `/archive` subpath.